Before recommending a new tool to colleagues, a team lead at an insurance brokerage likes to know two things: who built it, and whether the marketplace listing carries any mark from the company that runs the marketplace. He is looking at an add-on that would let his staff send documents through their Kolena Agents from a conversation.

The listing for the Kolena plugin in the Claude plugin marketplace answers both questions. Its "Made by" field names Kolena, so the plugin comes from Kolena itself. The listing is also marked "Anthropic verified."

To check this himself, he can open https://claude.com/marketplace/plugins/kolena and read the label and the maker field. The same page has a "Plugin source" entry with a "View source" link.